Five courts supply the case law that one Claude marketplace plugin can search. Three are the Constitutional Court, the Supreme Court and the Supreme Administrative Court, and the other two are the Court of Justice of the European Union (CJEU) and the European Court of Human Rights (ECtHR). That plugin, Vasara, also covers EU regulations, EU directives and the national legislation of Lithuania, according to its listing.